# How the Inference hooks circuit breaker works

Inference hooks, available only to Claude Enterprise organizations, send prompts, tool calls and (in beta) uploaded files to an AI security server that the organization chooses, and hold each one for an allow or deny verdict. The circuit breaker governs what happens when that server keeps failing.

Sustained webhook failures attributable to the server trip the breaker. Enforcement then stops: Anthropic no longer contacts the server with inspected requests, and the organization's **Failure handling** choice decides every one of them. If that choice is **Block the request**, users stay blocked until the breaker resets.

A single breaker covers everything. Failed file checks add to the same count as failed prompt and tool call checks, and a trip halts checks of every kind, whichever kind caused it.

Two signals announce a trip. Administrators get a notice in the claude.ai notification center. The organization's Activity Feed also receives an `inference_hooks_circuit_breaker_tripped` activity, one for each trip rather than one for each affected request, provided the Compliance API is enabled for the organization. A SIEM that ingests the feed can alert on it.

The breaker closes again in either of two ways:

1. **By hand.** Repair the server, then switch **Enforce verdicts** back on.
2. **On its own.** Beginning 3 minutes after the trip, Anthropic probes the server in the background with a test request, at most about once per minute. No user request takes part. Any valid verdict, allow or deny, resets the breaker and enforcement resumes. Without a valid verdict, the breaker remains tripped and probing continues. This path works only while the Inference hooks settings are unchanged since the trip.